**Q: I assumed `getItems()` gives me everything in a list. My PHP script prints some batch IDs and stops, though I have more. What am I missing?**

`getItems()` covers only the page you're holding. The Anthropic PHP SDK gives a Claude API list response two ways to loop, and they differ in scope:

```php
$page = $client->beta->messages->batches->list(limit: 20);

// Current page only
foreach ($page->getItems() as $item) {
    echo $item->id, PHP_EOL;
}

// Current page plus every page after it
foreach ($page->pagingEachItem() as $item) {
    echo $item->id, PHP_EOL;
}
```

Switch to `pagingEachItem()` for the complete set. It makes additional network requests as it goes, and it includes the current page's items, so running both loops as above prints the first page twice.